Nearly every line of Aiko's new password-reset feature runs during her tests, yet she is uneasy. Running a line is not the same as proving it behaves correctly when an input is empty or a request fails.

Her worry matches the focus of `pr-test-analyzer`, an agent in the PR Review Toolkit plugin that examines test coverage quality and completeness. It weighs behavioral coverage against line coverage, looks for critical gaps, judges test quality and resilience, and checks edge cases and error conditions. The plugin suggests running it after creating a PR, when adding new functionality, or to verify that tests are thorough. Aiko has just added functionality, so she can type one of these:

```
"Check if the tests are thorough"
"Review test coverage for this PR"
"Are there any critical test gaps?"
```